**Engineering journal: a cache complaint, read before anything was changed**

*Morning.* Our Claude API support agent logs zero cache reads. I ran `/claude-api latency-optimize`, the skill subcommand for cutting time per completed task, told it that prompt caching isn't working, and said I wanted the problem worked on.

It began by reading the loop that makes the API calls, with two things to establish. One was whether a cache breakpoint, the marker that prompt caching relies on, is set. The other was whether anything edits, trims or reorders earlier messages, `system` or `tools` between calls.

*Findings.* A breakpoint is set. A helper of ours, however, deletes the oldest messages before each call, and the reply named the place where that happens. Had nothing altered the history, the workflow would have reported exactly that, which counts as a result too.

*What I was asked.* After the findings came one `AskUserQuestion` call about restrictions. The workflow asks these a single time, as multiple choice, with four questions at most. Their wording and options are fixed, and each first option is labelled "(Default)". I kept the defaults.

Beyond those questions, a first reply holds either no decision or one. The count is by things that I have to decide, so bundling several under one numbered item wouldn't get around it. The decision comes last and concerns only what my request and the repository left open. Mine was an offer, made once, to run `/claude-api preserved-thinking-migration`. That subcommand is offered when a loop turns out to change earlier messages, `system` or `tools` between calls, as ours does.

*Afternoon.* I accepted, and the migration work continued in the same session as the latency investigation. I won't record any fix as a win until our eval shows that quality held and a measurement shows a shorter wait.